**Decoding a token from our GKE pod shows some `google.compute_engine` fields. Are they any use for controlling Claude API access?**

They are. A Google identity token requested from GKE with `format=full` includes three extra claims: `google.compute_engine.project_id`, `google.compute_engine.zone`, and `google.compute_engine.instance_name`. In Claude API Workload Identity Federation, you can use them to scope access to a specific cluster or node pool.

Reference them in the federation rule's `condition` matcher, which holds a Common Expression Language (CEL) expression. For example:

```text
claims.google.compute_engine.project_id == "my-project"
```

These claims belong to the Google-signed token you get through GKE Workload Identity, where the Kubernetes service account is bound to a Google service account and the issuer is `https://accounts.google.com`.